**What's inside `spend_summary`?**

*Q: Fields of `spend_summary` on a Claude API spend limit increase request?*

The example response for the Claude API's Get Spend Limit Increase Request endpoint, `GET /v1/organizations/spend_limit_increase_requests/{spend_limit_increase_request_id}`, shows a `spend_summary` object with nine fields:

- `actor`
- `amount`
- `auto_raise`
- `currency`
- `period`
- `period_to_date_spend`
- `scope`
- `source`
- `spend_limit_id`

In that example, `actor`, `auto_raise`, `scope` and `source` are nested objects, and the other five are strings. The names `actor` and `period` appear both inside `spend_summary` and at the top level of the response, so take care to read them from the level you intend. While the request is `pending`, the summary is live for the requester at the request's period.